**Oops, uploaded the wrong draft to Claude's Files API. How do I get rid of it in TypeScript?**

Pass its file ID to `client.files.delete()`:

```typescript
import Anthropic from "@anthropic-ai/sdk";

const client = new Anthropic();

await client.files.delete("file_011CNha8iCJcU1wXNR6q4V8w");
```

Without that call, a file persists until its optional expiry, if it has one. An expiry is set at upload with `expires_in_seconds` and can't be changed later, so a draft uploaded without one stays until you delete it. Expiry also isn't a guaranteed-deletion control.

Deleting is free. The call needs `@anthropic-ai/sdk` 0.119.0 or later and no beta header, and the Files API isn't available on Amazon Bedrock or Google Vertex AI.